**I'm new to the Zoom plugin for Claude and building on the Electron Meeting SDK. I heard there's a file for finding the docs by feature rather than reading everything. Is that right, and what's it called?**

Yes, that's right. The file is the Module Map, named `module-map.md`. The Electron API Reference in the Meeting SDK skill of the partner-built Zoom plugin (in Anthropic's knowledge-work-plugins GitHub repository) links to it with this line:

```markdown
Use [Module Map](module-map.md) to navigate quickly by feature area.
```

The Electron API Reference, `electron-reference.md`, lists the kinds of module docs in its reference set, such as settings controllers or raw data and advanced modules. For moving through that Electron Meeting SDK documentation quickly by feature area, it sends the reader to the Module Map.